Using local Model Context Protocol (MCP) servers, prompts or resources with Claude from Ruby or PHP starts with installing an official MCP library beside the Anthropic SDK, because the client-side MCP helpers use it. In Ruby, that library is the `mcp` gem:

```bash
bundle add anthropic mcp
```

In PHP, it is the MCP PHP SDK, whose package name is `mcp/sdk`. The Composer command also includes `guzzlehttp/guzzle:^7`:

```bash
composer require "anthropic-ai/sdk" "guzzlehttp/guzzle:^7" "mcp/sdk"
```